An engineer maintaining a warehouse scheduling tool reads a recovery checklist in which some customers must "approve again" and others must "link again". She is about to write one script that unlinks everybody and starts from scratch.

In Linked billing, the Claude API beta that lets customers pay for a product's Claude usage through their own Claude organization, the two terms name different procedures.

- **Approve again** means sending the customer through the same approval as when they first linked. The back end uses the customer's existing user profile, and the customer isn't unlinked first.
- **Link again** means following Anthropic's guide "Link a customer again", which covers each case.

Her blanket script would unlink customers who only need to approve again. She should sort customers by the term that applies, and leave the approve-again group linked while they repeat the approval.